**`IZoomVideoSDKVirtualAudioMic` (Zoom Video SDK for Linux)**

`IZoomVideoSDKVirtualAudioMic` is the virtual microphone interface that the Zoom Video SDK for Linux provides for audio injection. The Zoom plugin's API reference in anthropics/knowledge-work-plugins lists four callbacks: `onMicInitialize`, `onMicStartSend`, `onMicStopSend` and `onMicUninitialized`. The first one passes an `IZoomVideoSDKAudioSender*`. That sender's `Send` method takes the data, its length and the sample rate, and returns a `ZoomVideoSDKErrors` value.

```cpp
class IZoomVideoSDKVirtualAudioMic {
public:
    virtual void onMicInitialize(IZoomVideoSDKAudioSender* sender) = 0;
    virtual void onMicStartSend() = 0;
    virtual void onMicStopSend() = 0;
    virtual void onMicUninitialized() = 0;
};

class IZoomVideoSDKAudioSender {
public:
    virtual ZoomVideoSDKErrors Send(char* data,
                                   unsigned int dataLength,
                                   int sampleRate) = 0;
};
```